**Matching a shown survey to its answer in Claude Code telemetry**

One session quality survey in Claude Code can produce several OpenTelemetry records, since both showing the survey and answering it are logged. To connect the records from the same survey instance, group them by the unique ID in `appearance_id`. The lifecycle stage of each record, such as `"appeared"`, `"responded"`, or `"transcript_prompt_appeared"`, is in `event_type`. These records are `claude_code.feedback_survey` events, whose `event.name` is `"feedback_survey"`.